`GET /v1/organizations/analytics/connectors` is a beta endpoint of the Claude API, titled Get Connector Usage. It belongs to the organization analytics part of the API and reports usage broken down per connector. Each request covers a given day. The results use cursor-based pagination, meaning that they arrive in pages and a cursor marks the position from which the next page continues.

```
GET /v1/organizations/analytics/connectors
```